Reviewing working habits as a group, then recording the result somewhere Claude is able to read, treats those habits as shared property of the team. No single member owns them. That idea is the stated key takeaway of the lesson on reviewing your team's habits, found in the Claude Academy course "Introduction to Claude Tag."